For interleaved thinking, Claude Opus 4.6 (`claude-opus-4-6`) is an exception among Claude API models that still accept manual extended thinking. Interleaved thinking means thinking between tool calls. Claude Sonnet 4.6 can get it in manual mode through the `interleaved-thinking-2025-05-14` beta header (deprecated there), but Claude Opus 4.6 cannot: a `type: "enabled"` request with `budget_tokens` does not interleave on it. Only adaptive thinking does. Because thinking is off by default on Claude Opus 4.6, the request has to set it explicitly:

```json
{"thinking": {"type": "adaptive"}}
```